Every `.md` file in a custom Claude skill, whether `SKILL.md` or an extra such as `EXAMPLES.md`, belongs to the same loading step, according to the custom skills notebook that the Claude Cookbook published on October 15, 2025. That notebook gave a recommended token cost of less than 5,000 tokens for the step, which happens when the skill is relevant. In progressive disclosure, the three-stage loading scheme for skills, this step is stage 2, named instructions.